**Q: How can I tell which telemetry comes from Claude Tag and which comes from other Claude Code sessions?**

Turn on the entrypoint attribute, which records how each session was launched and is off by default:

```
OTEL_METRICS_INCLUDE_ENTRYPOINT=true
```

With that set, Claude Code's OpenTelemetry metrics and events carry `app.entrypoint`, and Claude Tag sessions report the value `claude-in-slack`. Filter on that value to isolate them. Other launches use different values, such as `cli`, or `remote` for cloud sessions. Because server-managed settings don't configure Claude Tag sessions, add the variable to the environment variables of the shared cloud environment that is your organization's default or is pinned to the channel.